**Q: Is an MCP "prompt" just another name for a system prompt?**

It means something different. In the Model Context Protocol (MCP), a prompt defines a reusable set of user and assistant messages that clients can invoke. The server holds the definition, and a client can list the available prompts and request one by name, passing values for any arguments it takes. What comes back is a group of messages forming a conversation that can be fed directly into Claude. One example is the "format" prompt in the Claude Academy course on Claude with Google Cloud's Vertex AI: it takes a `doc_id` argument and asks for that document to be rewritten in Markdown, so one definition serves any document that the user selects.